**I clicked through from Google Cloud into the Claude Console and it isn't the organization my company has used for ages. Did setup go wrong?**

Nothing went wrong. Setting up Claude Models on Google Cloud (Anthropic managed) creates a brand-new Anthropic organization for your Google Cloud project. Clicking **Open Claude Console** on the Claude page in the Google Cloud console signs you in to that new organization.

It stands apart from every Anthropic organization your company had before, and a Claude Enterprise organization is no exception. Setup neither reuses the older organization nor signs you in to it. Moving over from an existing Anthropic organization is a separate process from these setup steps.